The content of a reply from the Claude Messages API shows which kind of outcome occurred. If the body holds a message, the request succeeded, and a field in that body explains why Claude's generation stopped normally, whether the answer was finished, cut off at a token limit or paused. That field is `stop_reason`. If the reply instead carries error details and its HTTP status is 4xx or 5xx, processing of the request failed, and the outcome is an error rather than a stop reason.